`stream.get_final_message()` is the method in the Claude API Python SDK that returns the full message from a stream opened with `client.messages.stream()`. Call it inside the `with` block, once the loop over `stream.text_stream` (the iterator of text chunks) has run out. The object it returns carries usage data, and the output token count is at `usage.output_tokens`.

```python
with client.messages.stream(
    model="claude-opus-5-6",
    max_tokens=64000,
    messages=[{"role": "user", "content": "Hello"}]
) as stream:
    for text in stream.text_stream:
        print(text, end="", flush=True)

    final_message = stream.get_final_message()
    print(f"\n\nTokens used: {final_message.usage.output_tokens}")
```